Someone who wants to read Capital Group's most recent investment thinking without leaving Claude, and who holds a Capital Group Capital Ideas Pro account, can do so through the Capital Group plugin. That account is required. The plugin's listing is in the Claude Marketplace, at the address claude.com/marketplace/plugins/capital-group, where an "Add to Claude" button appears.